**`user.message` after an interrupt: a Python example**

A `user.message` decides what happens to open workflow runs (executions of agent-written workflows) after an interrupt in Claude Managed Agents (beta).

```python
client.beta.sessions.events.send(
    session_id,
    events=[
        {
            "type": "user.message",
            "content": [{"type": "text", "text": "Continue your workflow runs."}],
        },
    ],
)
```

The runs might be waiting for such a message. Asking the agent to stop them instead ends each with `result` `{"type": "stopped"}`. The message returns 400 when the session is `idle` with `budget_reached`, until you raise or remove the budget. It also returns 400 at `requires_action` until you answer the waiting calls, although a session with async tools can accept it.